**Q: Looking at the hemoglobin pattern used for single-cell QC in Anthropic's bio-research plugin, it seems written to skip Hbp1. Am I reading it correctly?**

You are. The scverse QC guidelines in the plugin's single-cell-rna-qc skill match hemoglobin genes with either of these patterns, which exclude Hbp1/HBP1:

```
^Hb[^(p)]
^HB[^(P)]
```

The matched genes give hemoglobin content, the percentage of a cell's counts that come from hemoglobin genes. In non-blood tissues this metric indicates blood contamination, and the guidelines call it particularly important for tissue samples such as brain and liver.